For a tabletop role-playing companion, a hobbyist developer wants Claude to have a tool for remembering campaign details. She is working in C# and was about to design her own note-keeping tool definition from scratch.

Claude Platform provides a memory tool, and the Anthropic C# SDK has a class for it: `MemoryTool20250818`. It is wrapped in a `ToolUnion` and placed in the request's `Tools` list. The memory tool is non-beta, so the companion uses `client.Messages.*` with the `MessageCreateParams` from `Anthropic.Models.Messages`.

```csharp
using Anthropic;
using Anthropic.Models.Messages;

AnthropicClient client = new();

var message = await client.Messages.Create(new MessageCreateParams
{
    Model = "claude-opus-5-6",
    MaxTokens = 1024,
    Tools = [new ToolUnion(new MemoryTool20250818())],
    Messages = [ new UserMessageParam { Content = "Remember that the innkeeper is a spy." } ],
});
```

The class name has no `Beta` prefix, which matches its place on the non-beta path.